**Q: Can I use `last_sync_ended_at` as "time of last successful sync" on a dashboard?**

No, that label would mislead. On a plugin marketplace returned by `GET /v1/organizations/plugin_marketplaces`, in the Claude API's beta Plugins API for Claude Enterprise organizations, `last_sync_ended_at` is an RFC 3339 timestamp for when the most recent synchronization attempt to finish did so, and a failed attempt counts just as a successful one does.

A timestamp doesn't even guarantee that a synchronization ran. For a repository marketplace on which none has run yet, the field holds the time the marketplace was created. For a marketplace that isn't synchronized from a repository, such as a `manual` one, it is null. Display `sync_status` beside it to show the most recent synchronization's outcome.